**Showing that every requirement has a test**

Tomás contributes tests for a Model Context Protocol (MCP) proposal and has been keeping a private spreadsheet that matches each rule in the text to a test. MCP's process for Specification Enhancement Proposals (SEPs) has an official artifact for this job: the traceability file, `sep-NNNN.yaml`, kept in the MCP conformance repository.

The file maps every MUST, MUST NOT, SHOULD and SHOULD NOT in the SEP's Specification section to one of two things: a check ID, or a documented exclusion. When an exclusion exists because of a framework gap, it also needs a tracking issue.

A Standards Track SEP that introduces or modifies observable protocol behavior needs this file before it can reach `final`. For the traceability format, Tomás should read SEP-2484, which also defines the dispute process.